**Worked example: two requests handled with Claude's text editor tool**

The text editor tool in the Claude API lets Claude request file operations: viewing a file or directory, viewing a range of lines, replacing text, creating a file, and inserting text at a given line. The Claude Academy course "Building with the Claude API" demonstrates it with two prompts. The course supplies one tool version for models whose names start with "claude-3" and another for all other models.

**Request 1: read only**

> Open the ./main.py file and summarize its contents

Claude takes three steps. It uses the text editor tool to view the file, it reads the contents, and it provides a summary. Only the viewing capability is needed here.

**Request 2: read, modify and create**

> Open the ./main.py file and write out a function to calculate pi to the 5th digit. Then create a ./test.py file to test your implementation.

This single prompt leads Claude to chain several operations:

1. It views the existing `main.py`.
2. It replaces the contents of `main.py` with a new implementation that includes the pi calculation function.
3. It creates `test.py` with unit tests for that function.

**Who does the file work**

In both cases, Claude asks for each operation and the developer's application performs it. When Claude views `main.py`, a function in the application reads the file. When Claude creates `test.py`, a function in the application writes it. The first request therefore needs a handler for viewing files, while the second needs handlers for viewing, replacing text and creating files.